Pet-grooming salons can start chatting with a scheduling bot seconds after they sign up. The bot's developer planned to register new salons with Anthropic in a batch at midnight, which leaves each salon's first day without anything to label its calls.

The label is the ID of a user profile, the Claude API record for one end customer. That user profile has to be created before the first request sent with its ID, and onboarding is a common place to do it. The signup flow calls `POST /v1/user_profiles`, receives an opaque `uprof_` ID and stores it on the salon's record. The call isn't idempotent, so it should run once per salon.

From then on, every request made for the salon includes the ID. The last step is to check that the salon's requests actually carry it.